A board-game rules chatbot in Python saves every Claude reply to disk. Its developer added a sanitizer that deletes unfamiliar `fallback` blocks before saving, fearing the API would reject them later.

Those blocks mark a handover from a model that refused to a backup model. They come from `BetaRefusalFallbackMiddleware`, the client-side refusal fallback middleware in the Claude Python SDK, which is in beta. The sanitizer can go: the middleware removes `fallback` blocks from the history before each request leaves, so responses can be stored unchanged.

That holds only for clients that run the middleware. A replay tool built on the Rust SDK, which has no such middleware, sends the blocks as they are, and the API then needs a `server-side-fallback` beta. Also, Python strips only the `fallback` blocks, so after a handover partway through a stream, the app still leaves out that turn's earlier leftover blocks itself.